**`tool_result` as the reply to an instant call**

The `tool_result` block carries an application's answer to a tool call from Claude. When the tool completes immediately, the application reads the `tool_use` block in the Messages API response, runs the tool, and formats a `tool_result` in reply. In an async tool loop, a quick tool that fails still needs an answer, because the error must not end the loop. This Python dictionary shows such a failed result, where `tool_use_id` identifies the call being answered:

```python
{
    "type": "tool_result",
    "tool_use_id": tool_use_id,
    "content": "list_packages could not read the repository.",
    "status": "failed",
}
```